**Is "our history handling is lossy" specific enough as a finding?** *First time writing up why Claude's thinking blocks get invalidated in our app.*

No, a reader can't act on that. On preserved-thinking models such as Claude Mythos 5.1, editing an earlier turn invalidates every `thinking` block after it, and a migration report for the Claude API identifies each such cause in four ways:

- **Pattern**: which kind of edit it is.
- **Site**: where it happens in the code, written as file:line.
- **Traffic class**: which class of traffic it affects.
- **Deliberate?**: whether the edit is made on purpose.

Trimming old tool results later and dropping media under a size cap, for example, are two causes, and each gets its own row with all four filled in.